Making a blocked library request fail immediately is the goal when an enterprise shuts off the JavaScript library hosts used by artifacts in claude.ai and the Claude Desktop app. Those hosts are `cdn.jsdelivr.net`, `cdn.tailwindcss.com`, `code.jquery.com`, `cdn.plot.ly`, `unpkg.com` and `cdnjs.cloudflare.com`. Blocking them disables whatever in an artifact needs a library, with no fallback, and the block should be set up as a fast rejection.